**Q: A reviewer got the facts wrong and I have records to prove it. Will the review-reputation skill in Anthropic's Small Business plugin write me a thorough rebuttal?**

It steers Claude away from arguing in public. For a reply to a critical review, the skill's instruction is to correct one factual point, offer a real contact route, and stop, all in under 60 words. The audience that matters is the next customer who reads the exchange and judges how your business behaves when provoked. According to the skill's gotchas file, even a correct, well-evidenced rebuttal loses that reader.